# Anatomy of a web search tool entry

In the Claude Messages API, web search is a single object in the request's `tools` array. Two fields identify it: `type` names a version of the tool, such as `web_search_20250305` for basic search, and `name` is `"web_search"`. A small Python request looks like this:

```python
import anthropic

client = anthropic.Anthropic()

response = client.messages.create(
    model="claude-opus-5-6",
    max_tokens=4096,
    messages=[{"role": "user", "content": "What's the weather in NYC?"}],
    tools=[{"type": "web_search_20250305", "name": "web_search", "max_uses": 5}],
)
print(response)
```

The other fields are optional, and each one answers a different question:

| Field | Question it answers |
|---|---|
| `max_uses` | How many searches are allowed? |
| `allowed_domains` | Which domains are the only ones results may come from? |
| `blocked_domains` | Which domains must never appear in results? |
| `user_location` | Which place should results be localized to? |
| `allowed_callers` | Does Claude call search directly or from code execution? |
| `response_inclusion` | How do results consumed by code appear in the response? |

The two domain lists are alternatives, so an entry carries one or the other.

The last two rows depend on the version. Every version accepts `allowed_callers`, but its default moves from `["direct"]` to `["code_execution_20260120"]` on `web_search_20260209` and later. That newer default is what turns on dynamic filtering, in which Claude 4.6 and later models, and Claude Mythos Preview, write and run code that filters results before they reach the context window.

`response_inclusion` needs `web_search_20260318` or later. Its default is `"full"`, and it governs search result blocks that a completed code execution call in the same response consumed.